# Questions and answers: what belongs in a repository that uses the Claude Code GitHub Action

**Where do coding standards go?**
Put them in a file named `CLAUDE.md` at the root of the repository. It can describe code style, review criteria, rules specific to the project and the patterns that the team prefers. When Claude opens pull requests or responds to requests through the Claude Code GitHub Action, it follows what that file says. Keep it concise, since Claude reads it on every run.

**Can a workflow run a skill that the team keeps in the repository?**
Yes. The `prompt` input takes a skill invocation just as it takes plain text. For a skill under `.claude/skills/`, pass `/skill-name`. Order matters: `actions/checkout` has to come before the `anthropics/claude-code-action` step, because the checkout is what makes the skill files available on the runner.

```yaml
steps:
  - uses: actions/checkout@v6
    with:
      fetch-depth: 1
  - uses: anthropics/claude-code-action@v1
    with:
      anthropic_api_key: ${{ secrets.ANTHROPIC_API_KEY }}
      prompt: "/skill-name"
```

**Can the API key go in the workflow file too?**
No. Neither an API key nor an OAuth token should ever be committed. Store the credential in GitHub Secrets and reference it from the workflow, as the `anthropic_api_key` line above does.

**What changes with a Claude subscription?**
Replace the `anthropic_api_key` line with a reference to the OAuth token, which is also held as a secret:

```yaml
claude_code_oauth_token: ${{ secrets.CLAUDE_CODE_OAUTH_TOKEN }}
```